Each month, analysts on Stefan's finance team ask Claude to work through a multi-step cleanup of a different report. Everyone phrases the request from memory, steps get dropped, and only the file name really needs to change between runs.

Model Context Protocol (MCP) prompts suit this case. A prompt is a set of user and assistant messages defined on an MCP server, and it is both reusable and parameterized: the instructions stay consistent while variables allow customization. Stefan's developer defines the prompt once, in Python with `@mcp.prompt`, and the client supplies the changing value as an argument such as `{"doc_id": "financials.docx"}`. Prompts are particularly useful for complex workflows like this one, where the AI should receive properly structured instructions every time.